AI Fluency for Scientists (beta) is a course on Claude Academy. It is a structured program that teaches scientists how to approach their work in an AI-fluent way. The course runs to 40 lessons and takes about 3 hours in total. Finishing it earns no completion badge, and it is currently labeled as a beta.